Querying and updating employees, managing groups and inviting workspace members are Windmill tasks that can be requested in Claude. The tool names that concern employees include `employees_query`, `employees_update`, `employees_count` and `employees_groups_load`, while those that concern members include `members_query`, `members_count` and `members_invite`. All seven appear in the tool list of the Windmill HR connector in the Claude marketplace.